**Q: To dedupe QuickBooks sales-by-customer results, I keep the total row and throw away the parent row, correct? And do the same for products?**

It's the other way round, and products need no such step. The QuickBooks report traps file in Anthropic's Small Business plugin tells skills to drop rows whose metadata type marks them as a total, and to keep the parent summary row, which it calls "the real one." The drop happens before ranking, summing or computing concentration; otherwise a customer with sub-customers is counted twice.

Sales-by-product is unaffected by this double-counting because it has no parent/child structure, although the file documents other traps for that report.